Fewer misread instructions, output in the desired format, and a stronger ability to handle complex tasks are three gains that Anthropic labels accuracy, consistency and performance. When introducing example management in the Anthropic Console in October 2024, Anthropic credited all three to one technique, which it ranked among the most effective for response quality and particularly useful for exact output formats from Claude: adding examples to the prompt.